# Four wrong assumptions about carrying reasoning between Claude models

Each belief below concerns preserved thinking, where a client replays earlier `thinking` blocks. Reading rules apply on every platform that offers both models.

**"Claude Sonnet 5.5 and Claude Opus 5.5 share a version number, so they swap freely."** Only the upward move keeps the reasoning. Claude Sonnet 5.5 to Claude Opus 5.5 came back with `input_transformations` of `[]` on the Claude API on 2026-10-14. Claude Sonnet 5.5 cannot read Claude Opus 5.5's blocks.

**"A newer model reads everything older."** Claude Sonnet 5.5 does not read Claude Opus 5, nor any Claude Fable or Claude Mythos model. It accepts Claude Sonnet 5, Claude Opus 4.8, Claude Haiku 4.5, earlier models and Claude Haiku 5.5. A conversation begun on Claude Opus 5 keeps its reasoning on Claude Opus 5.5, which also reads earlier Opus, Sonnet and Haiku models, Claude Sonnet 5.5 and Claude Haiku 5.5.

**"Every block I send is billed."** Billing follows use. Blocks from Claude Opus 5 or Claude Fable 5 that are replayed to Claude Fable 5.1 reach the model and count as input tokens. Claude Fable 5.1's blocks replayed to either older model are left out of the call, and those tokens are not billed.

**"`prefix_mismatch_behavior` governs every drop."** It governs history edits. An `organization_binding_mismatch` drop of a Claude Sonnet 5.5 block results from routing a conversation between accounts, and the setting does not touch it. Blocks from models earlier than Claude Sonnet 5.5 are not subject to that binding.